**MCP client or MCP server: one side per project**

The Model Context Protocol (MCP) has two sides, a client and a server. In real-world projects, a developer typically implements only one of them. Someone writes an MCP server, and someone else writes an MCP client that connects to it. Building both components in the same project is the less usual case, seen for example in teaching projects that aim to show how the two sides interact.